**Setting up and editing a team in Zoom Contact Center**

Creating a team in Zoom Contact Center takes a POST request, identified in the API as `CreateTeam`:

```
POST /contact_center/teams
```

The existing teams can be seen with a GET to that path, which is `listTeams`. After creation, a team is handled at `/contact_center/teams/{teamId}`. Fetching it with GET is `getTeamDetail`, changing it with PATCH is `Updateateam`, and removing it with DELETE is `deleteTeam`. These five operations sit under the Teams tag of the Zoom Contact Center API.